**Continuing a paused request without changing it**

A follow-up to a paused request on the beta Claude Messages API has to preserve certain fields, and the blocks it appends have to be the complete ones returned before the pause. Breaking either rule produces HTTP status 400, with a message identifying the first differing field. Restoring the original value, or supplying the complete blocks, fixes the call. In `error.details.error_code`, this failure is reported as `resumption_request_changed`.